An engineer restricting an AWS role to their own Claude Tag agents has just two identity-token claims to match in the trust policy, `aud` and `sub`, so the organization check has to be written on the subject. Google Cloud allows slightly more: an attribute condition may test `tenant`, the Claude organization ID, or `sub`. Gateways and authorization servers have access to all claims, which lets them substitute `tenant` plus `agent_id` for `sub`, since those two carry the subject's organization and agent IDs.